After a hiring round, an IT administrator at a hotel chain needs to place forty new support staff into the right geographic group and then check who ended up where. Her app already has the permissions for creating and reading regions in Zoom Contact Center, and she asks whether those are the ones that apply.

The granular OAuth scopes reference in the Zoom plugin for Claude lists different scopes, or named app permissions, for region membership. According to it, Assign users to a region uses `contact_center:write:region_user:admin`, and List a region's users uses `contact_center:read:list_region_users:admin`.

Both name resources that differ from plain `region`, which appears in scopes such as `contact_center:write:region:admin` for Create a region. For her task she adds the two membership scopes:

```
contact_center:write:region_user:admin
contact_center:read:list_region_users:admin
```